**Choosing a bucket region with transfer costs in mind**

Network transfer costs can be affected if your Google Cloud Storage bucket sits in a different region from the one Anthropic uses to read and write it. For customer-owned storage under Enterprise Frontier Safeguards (beta), the allowed options appear in the Claude Console: open **Connect storage** and look at the **Google Cloud region** list, where every entry is usable. Anthropic's reads and writes come from `us-east5`, so `us-east5` is the region it recommends.